Both `claude-fable-5` and `claude-fable-5-1` entered ClaudeForFoundationModels, the project in the anthropics/ClaudeForFoundationModels repository, in one release on 2026-09-09. That release was 0.2.0, which was marked as breaking and adopted Xcode 27 beta 5. Fable 5.2 was not part of it and came later, in version 0.2.4 on 2026-12-21.